**Q: I tried starting a Claude Code cloud session and got an error pointing at API-key authentication. I spent a while poking at my key and got nowhere. Could the message be misleading?**

It could be, if you aren't signed in to claude.ai and you run an older version. When a cloud session was started without a claude.ai sign-in, the earlier error blamed API-key authentication. Claude Code 2.1.290, released October 5, 2026, improved that error: it named the two ways to sign in and stopped blaming API-key authentication.

The two options it names are the `/login` command and this one:

```
claude auth login
```

Sign in to claude.ai with either one, then start the cloud session again.